**Getting a finding to stop counting as open**

Replying in a finding's thread is not enough to keep later reviews from counting the finding as open; the thread has to be resolved. To make this clear, a note was added beneath the still-open findings list in follow-up reviews. The addition was recorded on September 10, 2026, in the Claude Code 2.1.268 release notes, under the Code Review feature.